An infrastructure lead at an online auction house is reviewing a TypeScript service that has Claude write lot descriptions. Every example she has seen passes an API key, and before approving the design she asks whether a key is the only way to sign in to the Claude API.

It is not. Workload Identity Federation is another of the Claude API's authentication options, named alongside API keys for users of the Anthropic TypeScript SDK. Anthropic's Authentication guide covers the available options, and that is where the team should compare them.

If the service stays with a key, `new Anthropic()` takes its `apiKey` from `process.env["ANTHROPIC_API_KEY"]` by default. A personal or service account key scoped to the organization also needs the workspace ID in the `anthropic-workspace-id` request header.